`verified_origin` is the boolean that travels with every `origin` in the `tool_info` object of an Inference hooks tool call frame (Claude Enterprise only). It is `true` solely when Anthropic itself connects to the server; `false` says no more than that Anthropic hasn't confirmed the origin. `origin`, given for some third-party tools, consists of the scheme, host, and non-default port of the server's URL, and private or local addresses such as `localhost` are possible. A tool without `origin` has an unknown location, which isn't the same as safe.